**Our Claude Code sessions run on our own hosts in a self-hosted environment, so nothing gets reported to Anthropic, right?**

That assumption is wrong. In Claude Code self-hosted environments, which are in public beta on Team and Enterprise plans, the runner process starts each session as a child process, and those session children send operational telemetry to Anthropic unless you switch it off.

To change that, set the telemetry variables, such as `DISABLE_TELEMETRY`, on the runner process. The server can hand the runner environment variables of its own, but the runner re-asserts your telemetry variables after it applies those. Your setting as the operator therefore wins over whatever the server sends.